**My plan for a Claude Code skill: one injected script prints more `` !`command` `` lines, and those get run in turn. Will that work?**

No. Claude Code performs the substitution once, over the original skill file. Each `` !`<command>` `` placeholder, which runs a shell command before the skill content reaches Claude, is replaced by the command's output as plain text. Claude Code doesn't re-scan that output, so a command cannot emit a placeholder for a later pass to expand.

If your script prints `` !`git status --short` ``, Claude receives those characters literally and the status command never runs as an injection. Any command you want injected has to be written in the skill file itself.